**Q: Besides the quickstart and the Claude bot, what other Zoom chat sample apps can I read through?**

The Zoom plugin, a partner-built Claude plugin in Anthropic's knowledge-work-plugins repository, has a Team Chat skill named `build-zoom-team-chat-app`. Its sample code list includes three more repositories from Zoom's GitHub organization:

- The Unsplash Chatbot, `zoom/unsplash-chatbot`, is an image search bot.
- The ERP Chatbot, `zoom/zoom-erp-chatbot-sample`, shows enterprise integration.
- The Task Manager, `zoom/task-manager-sample`, is a full CRUD (create, read, update, delete) app.

These three sit alongside the two you mentioned, `zoom/chatbot-nodejs-quickstart` (the official tutorial) and `zoom/zoom-chatbot-claude-sample` (AI integration).